**Managing SSH for Claude Desktop on 3P users**

For SSH in Claude Desktop on 3P (third-party), the host allowlist lives in `sshHostAllowlist` and the connections live in `sshConfigs`. The client program is set with `sshClientPath` and the connection engine with `sshTransport`. The case where the sandbox cannot start on an SSH host is covered by `sshHostSandboxUnavailable`, and SSH and WSL file downloads are covered by `remoteFileDownloads`. Those six Capabilities keys work with the Admin Console too. Using preinstalled programs on SSH hosts is the exception, because its key, `sshHostProgramsPreinstalled`, is not marked for the Admin Console.